**Questions and answers: the format and agenda of "Claude Rearview Roadmap Review: October 2026"**

*When was the webinar scheduled, and who was to present it?*
Anthropic listed it for Oct 22, 2026, 2:00 to 2:45 PM PT, a 45-minute slot. The Anthropic product team was to present it live.

*Was it about upcoming releases or past ones?*
It was announced as a look back at what had already shipped, including what each change meant for an organization's admins and its users.

*Was every launch going to be demonstrated?*
The announced format gave one launch a full demo. That live demo was to show how the launch works end to end.

*How much time was set aside for questions?*
The format included 15 minutes of open Q&A.

*What was an admin supposed to learn about enabling new launches?*
The agenda covered which recent launches were ready to turn on and which admin settings came with them.

*Which parts of Claude did the review of changes span?*
It was to cover changes across Claude apps, enterprise controls and the Claude Platform.

*Did the agenda address setup?*
Yes. One agenda item was where to find setup guides for everything covered in the webinar.